**Before I hand-roll a "retry on refusal" wrapper in PHP because our provider lacks server-side fallbacks, has Anthropic already built one?**

It has. The Anthropic PHP SDK includes `RefusalFallbackMiddleware`, which retries refused `->beta->messages` calls for providers without server-side refusal fallback support. You attach it by giving the client this argument:

```php
use Anthropic\Lib\Middleware\RefusalFallbackMiddleware;

// argument for the client
requestOptions: ['middleware' => [new RefusalFallbackMiddleware([['model' => 'claude-opus-4-8']])]]
```

Write the model as your provider's own model ID, so check how that provider names Claude Opus 4.8 before copying the string. Requests also need one `new BetaFallbackState()` per conversation, passed as `requestOptions: ['fallbackState' => $state]`. On `MantleClient` (Amazon Bedrock) and `Foundry\Client` (Microsoft Foundry), your wrapper is still needed, since the retry there is yours to write.